**Do the dependency-map reviewers in the Claude Code Migration Kit just return pass or fail?**

They don't. The kit's dependency-map prompt asks its two skeptic reviewers for evidence and specifically not for a verdict. For each sampled file, a reviewer lists the direct in-repo dependencies by reading the code itself and returns rows with file:line evidence. Those rows are then diffed against the script-generated map in both directions, to find edges the script missed and edges it invented. Each discrepancy is checked against the source line before anyone touches the script, and only a discrepancy confirmed there counts.